**I heard the OneSignal plugin comes with an MCP server so Claude can query OneSignal directly. Is that true, and do I have to log in every time?**

It is true, and you sign in only once. The OneSignal plugin for Claude Code bundles the OneSignal MCP server, the component that lets Claude work with OneSignal directly. Through it, Claude can look up users, check delivery stats and send test messages. The first time Claude uses the OneSignal MCP server, you sign in through your browser. The server is included alongside the plugin's three skills, which are setup, credentials and verify.